**What did early users of Rocket.new complain about?**

The look of the sites. Rocket's team of 35 engineers had concentrated from the start on depth, which meant generating a complete multi-page website from a single prompt so that users wouldn't have to refine their way there. Early feedback confirmed that this approach worked, but it also exposed a gap in visual design. In Anthropic's case study on the company, CEO and co-founder Vishal Virani put it this way: "The constant feedback was that our solutioning is good, but the designs look outdated." Users wanted to keep the comprehensive output Rocket was known for and also get design that felt current and intuitive.